**The SMTP server at my company listens on 2525. How do I make self-hosted Claude Managed Agents connect there, and is there an encryption mode I need to pick?**

Set `mail.port` (environment variable `CMA_MAIL__PORT`). Left unset, it's `587`.

```yaml
mail:
  host: smtp.example.com
  port: 2525
  from: cma-server@example.com
  recipients:
    - alerts@example.com
```

You have no mode to choose: the Managed Agents server connects only with STARTTLS, whichever port you name. So confirm that your SMTP server offers STARTTLS on 2525 with a certificate that the Managed Agents server trusts, and that the Managed Agents server can reach it directly. One value to avoid outright is `465`. With `mail.port` set to that, the server doesn't start.